**I'm already using the Claude Managed Agents beta, so MCP tunnels and dreaming should be switched on for me too, shouldn't they?**

Not automatically. Claude Managed Agents as a whole is in beta and can be used with cloud or self-hosted sandboxes with no application, but MCP tunnels and dreaming are on a narrower tier inside that beta: a more limited research preview. Having credentials and sending the `managed-agents-2026-04-01` beta header covers the general beta, while these two features need an extra step. To get them enabled, request access to the research preview through the form at https://claude.com/form/claude-managed-agents.